Halfway through an afternoon of refactoring, Deepak notices that his typos in the Claude Code prompt have stopped getting marked. They were marked an hour ago, and he hasn't touched his settings.

Claude Code's prompt spell checking runs aspell, hunspell, or ispell as a separate program, and it gives up on that checker after repeated trouble. If the checker fails, at startup or later in the session, Claude Code restarts it once. A second failure in a row ends checking until Claude Code itself is restarted.

Slowness is counted separately. Whenever the checker takes more than 15 seconds to answer, the words Claude Code was waiting on stay unmarked. After the third such delay, checking stops, again until a restart.

Either way, waiting won't bring Deepak's underlines back in this session. He exits Claude Code and starts it again.